`ZCC_CAMPAIGN_API_KEY` and `ZCC_WEB_API_KEY` are two `.env` keys in the Zoom plugin's Contact Center reference, part of Anthropic's knowledge-work-plugins repository. `ZCC_CAMPAIGN_API_KEY` is needed in campaign/web embed mode and provides campaign authorization for web embed. `ZCC_WEB_API_KEY` is needed in Web SDK/embed mode and is used for client-side Contact Center embed initialization. Both are found in Contact Center Admin -> Campaign Management -> Web and In-App -> Embed Web Tag.